`base64.standard_b64encode`, combined with `httpx2.get`, turns a remote PDF into a string that a Claude Message Batches request can carry. In Python, `httpx2.get(pdf_url, follow_redirects=True).content` downloads the file, the base64 function encodes it, and `.decode("utf-8")` produces the string.

```python
import base64
import httpx2

pdf_url = "https://assets.anthropic.com/m/1cd9d098ac3e6467/original/Claude-3-Model-Card-October-Addendum.pdf"
pdf_data = base64.standard_b64encode(
    httpx2.get(pdf_url, follow_redirects=True).content
).decode("utf-8")
```

The value of `pdf_data` then goes in the `data` field of the `document` block's `source`.